**The `caller` field as part of the pause check**

`caller` is a field on every `tool_use` block that records how the tool was called. A value of `{"type": "direct"}` marks traditional tool use, and a code execution version marks a call from Claude's code. In programmatic tool calling on the Claude API (`code_execution_20260120` or later), read `caller` together with `stop_reason`. The response is paused for your client when `stop_reason` is `"tool_use"` and a `tool_use` block has a caller like this:

```json
"caller": {
  "type": "code_execution_20260120",
  "tool_id": "srvtoolu_abc123"
}
```

Responses use this tag even when the request declared `code_execution_20260521`.